**Mid-conversation model switch: request outcomes**

A mid-conversation model switch changes the model that serves a Claude API conversation whose history holds `thinking` blocks. As of 2026-09-03 it does not fail the request. Four cases return 200: an upgrade, a downgrade, a round trip (away to another model and back), and a downgrade combined with an edit to the history. The result holds with `prefix_mismatch_behavior` set to `"error"` and with it set to `"drop_block"`.